**Q: How do I watch Claude Desktop's MCP logs live while I reproduce a problem?**

On macOS and Linux, a `tail` command lists the recent Model Context Protocol (MCP) log lines and then follows new ones as Claude Desktop writes them.

macOS:

```bash
tail -n 20 -f ~/Library/Logs/Claude/mcp*.log
```

Linux:

```bash
tail -n 20 -f ~/.config/Claude/logs/mcp*.log
```

Windows is the exception. This PowerShell command shows only recent logs and does not follow new ones:

```powershell
type "$env:AppData\Claude\logs\mcp*.log"
```

The `mcp*.log` pattern matches both `mcp.log`, which has general logging on connections and connection failures, and the `mcp-server-SERVERNAME.log` files, which have each server's stderr output.